`claude mcp add` is the Claude Code command that registers an MCP server, a program that gives Claude extra tools such as finding and booking rooms. When it runs with no `--scope` option, it uses local scope: the server is saved for you alone, and only for the project you are in at that moment. Claude then lacks those tools in your other projects, and a teammate who clones the same repository doesn't get them either.

```bash
claude mcp add rooms -- \
  uvx --from "mcp[cli]==2.4.0" mcp run /path/to/server.py
```